**Claude Cookbook: "Multi-modal" (LlamaIndex)**

"Multi-modal" is a Claude Cookbook notebook by Ravi Theja, published on March 8, 2024. It demonstrates `AnthropicMultiModal`, LlamaIndex's Anthropic MultiModal LLM class, as a way to understand and reason about images from Python. The notebook works through three tasks in order. First it describes an image stored in a local directory, then it describes an image fetched from a URL, and finally it parses structured output from an image, turning a screenshot of stock trades into Pydantic objects.